The printer's deadline is Friday noon, and a conference organizer's developer plans to submit the very long proceedings digest to Claude at 11 a.m. that day. The request uses extended output, the beta feature of the Message Batches API that raises `max_tokens` from 128,000 to 300,000 through the `output-300k-2026-03-24` header, on Claude Opus 5.5.

One hour is too little margin. A single 300,000-token response can need more than an hour, and batches are processed asynchronously within a 24-hour window. The schedule should be built around those 24 hours, so the batch belongs in the queue by Thursday morning or sooner.

Extended output is billed at standard batch pricing, which is 50 percent below standard API prices. The feature exists only on the Message Batches API, and requests above 128,000 output tokens fail on Claude Opus 5.6 and Claude Sonnet 5.6.